# Troubleshooting: surprising results from Claude's `POST /v1/messages` (beta)

**The response is shorter than `max_tokens`.** This is expected. In the Claude Messages API, `max_tokens` is a ceiling on the number of tokens generated before stopping, and the model may finish before it gets there. The value is a number with a minimum of 0, and the highest allowed value differs from model to model, so check the maximum for the model you request.

**`usage.output_tokens` is larger than `max_tokens`.** Check whether the request uses server tools. The limit is enforced on each call to the requested model, and a request with server tools can call the model more than once. The reported output tokens can therefore exceed `max_tokens`.

**A 400 error comes back when the last message has the `assistant` role.** Ending `messages` with a partial `assistant` message is called prefill: the response continues directly from that text, which constrains part of the answer.

```json
[
  {"role": "user", "content": "What's the Greek name for Sun? (A) Sol (B) Helios (C) Sun"},
  {"role": "assistant", "content": "The best answer is ("}
]
```

Some models do not support prefill, and on those a request ending this way returns a 400. Remove the trailing `assistant` message or use a model that supports prefill.

**Two `user` messages were handled as one.** Claude models are trained to operate on turns that alternate between `user` and `assistant`. When a request has several `user` turns in a row, or several `assistant` turns in a row, the Messages API combines them into a single turn.